The above-level extension quality test in the math reference of Anthropic's `k12-lesson-differentiation` skill asks: "what new thinking does this require that the at-level student isn't already doing?" It lists four types. A new cognitive operation has students analyze, evaluate or create where at-level students apply (a Bloom/DOK shift). Structural insight involves generalization, equivalence or an inverse relationship. A forward-standard preview brings a real conceptual element from a higher-grade standard. An open generative task has students write a problem, design a counterexample or construct an argument. Notation swaps, more of the same and restatements are rejected.